**Q: My teammates don't use Claude much. If I build our app by chatting with Claude through the Softr connector, are they stuck needing my conversation to change anything?**

They aren't, according to Softr's listing in the Claude marketplace. It says everything Claude makes through the connector appears in Softr Studio exactly like work done by hand. You and your team can keep editing it afterward in the visual builder, and in the listing's words "nothing is locked into the chat." A page or workflow that Claude created shows up in Softr Studio the same way as one a colleague assembled manually.